**New to the Code tab. How do I point Claude at one particular file? I tried `@` in a fresh cloud session and the list was empty.**

You had the right idea. In the Code tab of Claude Desktop, typing `@` and then a filename, called an @mention, adds that file to the conversation context.

Cloud sessions have a timing quirk, though: `@` is unable to list files until your first message has gone out. When the list comes up empty, write the opening message without the file and send it. Then @mention the file in the message that follows, since `@` can list files from that point on.